An exemption from data retention helps a Claude customer on Legacy ZDR (Zero Data Retention) here only if it covers the program in question. Customers on Enterprise Frontier Safeguards (EFS), Anthropic's beta Zero Data Retention offering, face a different condition, which is that the combination works on some platforms only. These two rules determine who among EFS and Legacy ZDR customers can use the Cyber Verification Program.